After a third animal study wraps up, a pharmacology lead named Victor has to propose the next experiment, while his vice president has to decide which programs look most promising. All of the results live in Benchling.

Each can ask Claude through the Benchling integration, a remote connector to Benchling R&D platform data. Victor's need matches the recommendations use case:

"Based on our last three in vivo results in Benchling and recent FDA guidance, what should we test next?"

The vice president's matches portfolio insights:

"Aggregate results from our top five Benchling programs and highlight which ones are showing the strongest early efficacy signals compared with industry benchmarks."

Results follow each person's existing Benchling permissions. Access requires Benchling AI (Deep Research) and Benchling remote MCP enabled for the tenant, plus V3 API access including the AI Agents endpoint.